A quality engineer who works on mission-critical software wants a concrete example of what automated review turned up at a company with similar stakes. Anthropic's case study on Bito, whose developer tools run on Claude, gives one: On-Board Data Systems (OBDS), which develops aircraft software. According to the case study, in its first month developing aircraft software with Bito, OBDS's engineering teams found 473 issues across 136,500 lines of reviewed code. The OBDS team accepted 22% of Bito's suggestions without modification. That percentage counts the suggestions taken exactly as Bito offered them. The engineer notes the conditions beside the numbers: one company, its first month with Bito, and results as reported in Anthropic's case study.